# Worked example: reading a diff inspector's report

Suppose a team running a structure-preserving migration has used the stress-test prompt of Anthropic's Claude Code Migration Kit (`prompts/03-stress-test.md`). A workflow has translated three real files twice before any fan-out to the full codebase. One version followed the migration rulebook. The other came from Translator B, which had a scratch directory outside the repo containing only copies of the files and a single instruction to port them as a fluent engineer of the target language would. B never saw the rulebook or heard of it, which is what makes its output a baseline.

Both versions went through the target formatter, then to the diff inspector, a third context. Every remaining difference is now a row with quoted lines from each version, the rule section indicted or gap exposed, and an evidenced verdict. Here is how the team might read four hypothetical rows:

1. **Rulebook right.** The native version is wrong, so this difference indicts nothing.
2. **Native right.** The row names the section that produced the weaker translation.
3. **Both defensible.** The evidence does not condemn either version.
4. **Both wrong.** The prompt cites this category to justify its cost: Run 1's bakeoff caught a both-wrong bug that would have replicated across the entire fan-out.

Next the team looks at the overall pattern. The prompt says "The rulebook is the defendant here, not the judge", so matching the rules does not settle a row. Yet "native is wrong" has to remain sayable. A report in which each difference indicts a rule deserves as much suspicion as one in which none does.

Neither translation is kept. Nothing produced in this step ships, and only the rule changes carry forward.